One shared function handles every failure in an escape-room booking service's connector sign-up, and it always sends the browser back to Claude with an error. For two outcomes that is wrong.

Connector sign-up is part of signing in with Claude, a beta service. Claude sends your authorization server a request for access to the person's account, which you save. Your server then sends its own sign-in request to `auth.claude.com` to learn who the person is. Error redirects normally use the `redirect_uri` and `state` from Claude's request, with these exceptions:

* **Bad callback.** The returned `state` matches neither a saved request nor a flow that your product started, or `iss` is missing or wrong. Redirect to an error page on your own site.
* **Old request.** You saved Claude's request more than 30 minutes before the redirect. Claude refuses it, so skip the redirect and ask the person to connect again from Claude.